**Doesn't every agent in the pipeline need `cwd`?**

*I assumed each call in the Claude Cookbook vulnerability detection agent has to point at the target directory. The report step doesn't. Was it forgotten?*

The report step has no use for it. In that Python Claude Agent SDK tutorial (April 22, 2026), the report call only reformats triaged text supplied in its prompt, so it sets no `cwd` and lists no allowed tools:

```python
report_options = ClaudeAgentOptions(
    model=MODEL_NAME,
    system_prompt={"type": "preset", "preset": "claude_code", "append": ENGAGEMENT_CONTEXT},
    allowed_tools=[],
)
```

The find and triage calls do set `cwd=str(TARGET_DIR)`, because they read the target's code. The report call still keeps the same model (`MODEL_NAME` is `"claude-opus-4-7"`) and appends `ENGAGEMENT_CONTEXT`, the block recording the assessment's authorized scope, to Claude Code's preset system prompt.